The Granted plugin for Claude offers grant search in natural language, meaning that a user phrases a request in ordinary words. According to its listing in the Claude marketplace, the search reaches "virtually every grant opportunity in existence." The listing names three kinds of funding within that scope: federal grants, state grants and grants from private foundations.